# Troubleshooting: things that stopped working after Claude Desktop v7.37095.0

These entries cover behavior that changed in the Claude Desktop release of 2026-11-24.

### `git clone --local` fails in a Cowork connected folder
**Cause:** Cowork's shell commands began refusing new hard links in connected folders. `ln` and `cp -l` fail there for the same reason.
**Fix:** Copy the file instead of linking it.

### `tar x` reports an error and some file names are missing
**Cause:** The hard-link rule applies here as well. `tar x`, `cp -a`, `rsync -H` and a `mv` into a connected folder report an error and bring only one name of each hard-linked file.

### A Python desktop extension won't install, reinstall or start
**Cause:** Packages and downloaded Python moved into Claude's data folder, so the app downloaded them again after this update. A computer that can't reach a package index or Python downloads can fail at any of these three steps.
**Fix:** Give the computer access to the index and the downloads. The failure can last until it reaches them.

### A video won't pop out of its page
**Cause:** Picture-in-picture was removed for videos in pages shown in the app, and the built-in browser is included.

### A Code session starts without a required plugin or a skill
**Cause:** Look for `syncClaudeAiPlugins` or `syncClaudeAiSkills` set to `false` in Claude Code's managed settings. From this release, sessions usually start without whatever that key syncs, even required plugins and their hooks. Third-party deployments don't get this content.